**Writing our runbook for a leaked Claude compliance credential. Which steps and which activity fields go in it?**

For a leaked Compliance Access Key or Admin API key, delete the key immediately, rotate any downstream credentials it could reach, and audit the Compliance API Activity Feed (`GET /v1/compliance/activities`). Narrow the query with:

```
activity_types[]=compliance_api_accessed
```

Then filter in your own client, keeping activities whose `actor.type` is `api_actor` and whose `actor.api_key_id` matches the compromised key. Add a warning to the runbook: some Compliance API calls, successful ones included, leave no activity, so an empty result does not show that the key went unused. An Admin API key's calls to the Admin API appear under other activity types and need a separate query.